Array-shape syntax is the idiomatic style for request fields in the Anthropic PHP SDK: nested values are plain PHP arrays whose keys are written in camelCase. The prompt cache marker on a system text block is `cacheControl`, and the thinking budget for older Claude models, inside `thinking:`, is `budgetTokens`. That budget form returns a 400 on Opus 4.7+, Sonnet 5+ and Fable / Mythos 5/5.1/5.2, and it is deprecated on Opus 4.6 and Sonnet 4.6.

```php
['type' => 'text', 'text' => $prompt, 'cacheControl' => ['type' => 'ephemeral']]
['type' => 'enabled', 'budgetTokens' => 2048]
```